Input messages to the Claude Messages API come in three shapes, and they differ in the content that they accept. One shape allows only a string or an array of text blocks as `content`; this is `SystemMessageParam`, with `role: "system"`. The other two both take `MessageContentParam` content: `UserMessageParam` with `role: "user"` and `AssistantMessageParam` with `role: "assistant"`. All three are entries of the `messages` array.

```json
[
  {"role": "user", "content": "Hello there."},
  {"role": "assistant", "content": "Hi, I'm Claude. How can I help you?"},
  {"role": "user", "content": "Can you explain LLMs in plain English?"}
]
```